**Timeline: ending a Claude apps gateway trial on AWS and starting again**

The Terraform module at `examples/gateway/aws/terraform` in the anthropics/claude-code repository does the work of the AWS example's `setup.sh` through `terraform apply`, running Claude apps gateway on ECS Fargate. It is a working example, not a supported production deployment. A trial built with it ends in this order.

**While running.** The variable `deletion_protection` defaults to `true` and guards the RDS database and the Application Load Balancer (ALB). Three Secrets Manager secrets exist under fixed names: `gateway-postgres-url`, `gateway-jwt-secret` and `gateway-oidc-client-secret`.

**Step 1.** The operator sets `deletion_protection = false`.

**Step 2.** The operator runs `terraform apply`. This records the new value on RDS and the ALB and switches RDS to `skip_final_snapshot`. Skipping it leaves destroy refusing, as the provider checks state and not config.

**Step 3.** The operator runs `terraform destroy`. With protection off, the secrets are removed at once through `recovery_window_in_days = 0`, so their names are not held.

**The other branch.** If the deployment was destroyed with `deletion_protection = true` still in place, or an older copy of the module was torn down, scheduled deletions remain. A secret deleted with the default 30-day recovery window holds its name, and a later `terraform apply` hits a name conflict until that window elapses. Force-deleting each secret before re-applying clears the reservation:

```bash
for s in gateway-postgres-url gateway-jwt-secret gateway-oidc-client-secret; do
  aws secretsmanager delete-secret --secret-id "$s" --force-delete-without-recovery
done
```